Among the 24 tools listed for the Melon plugin in the Claude marketplace, four each stand alone under their own name prefix: `chart_get`, `newest_get_content`, `player_play_content` and `playlist_get_recommended`. Two more share the `recomm_` prefix and are recommendation tools: `recomm_dj_mallang_songs` and `recomm_similar_songs`. Melon is a music plugin for Claude that offers Melon charts, personalized recommendations and playback of songs directly in the Melon app.